**Questions and answers about Anthropic's webinar on Claude Code and Vertex AI**

*What is the webinar called, and where is it found?*
Its title is "Ship Code Faster with Claude Code on Vertex AI." It is listed as on demand on Anthropic's claude.com site and is described as a technical webinar.

*Does it show Claude Code in use, or only describe it?*
It shows it. Alongside a walkthrough of Claude Code's capabilities and its setup on Google Cloud's Vertex AI, there are live demonstrations in which Claude Code handles real coding tasks end to end.

*Which authentication topics does it address?*
It covers how the OAuth and API key authentication methods differ from each other, and how to avoid silent auth conflicts, with "auth" standing for authentication. It also covers the behavior of environment variables across sessions. All three topics belong to the part about getting up and running with Claude Code on Vertex AI.

*How does it relate Claude Code to everyday development work?*
One learning goal is to understand Claude Code's core capabilities and how they map to real development workflows. Another is to apply best practices for building with Claude Code on Google Cloud.

*Are developers' own questions part of the session?*
Yes. The webinar answers some of the top questions from the developer community about building with Claude on Vertex AI.